**I called search on the BM25 index from the Claude course and expected a list of strings. What am I getting back, and how do I read the text?**

In the Python example from the Claude Academy course "Building with the Claude API", `store.search` on a `BM25Index` (the store for BM25 lexical search) gives you pairs, each holding a document and a distance. Unpack both in the loop and read the chunk's text from `doc["content"]`, the same key used when the chunk was added:

```python
results = store.search("What happened with INC-2023-Q4-011?", 3)

for doc, distance in results:
    print(distance, "\n", doc["content"][:200], "\n----\n")
```

This prints each distance, followed by the first 200 characters of the matching chunk.